# Code review: a Java pull request upgrading the Claude SDK from v2 to v3

The pull request moves a service to Java SDK v3 (API version `2026-10-21`), where `MessageParam` is a union of one class per role. Four comments follow.

**System message blocks.** This line is left over from v2:

```java
builder.addSystemMessageOfBlockParams(List.of(ContentBlockParam.ofText(textBlock)));
```

System messages now use their own class, `SystemMessageParam.Content`, which is what `addSystemMessage` takes. Its blocks are `TextBlockParam`, so remove the `ContentBlockParam` wrapper along with the old method name:

```java
builder.addSystemMessageOfBlocks(List.of(textBlock));
```

The beta path needs `BetaSystemMessageParam.Content.SystemMessageContentBlock`, created with `ofText`, `ofToolAddition`, or `ofToolRemoval`.

**Missed builders.** You renamed `addUserMessageOfBlockParams` to `addUserMessageOfContentBlockParams` on `MessageCreateParams`, which is right. The builders for `StructuredMessageCreateParams`, `MessageCountTokensParams`, and `BatchCreateParams.Request.Params` need the same edit. The assistant version becomes `addAssistantMessageOfContentBlockParams`, and the beta `...OfBetaContentBlockParams` methods take these same v3 names.

**Content type.** References to `MessageParam.Content` should point to the top-level `MessageContentParam`. On that class, `ofBlockParams`, `blockParams()`, `isBlockParams()`, and `asBlockParams()` swap `BlockParams` for `ContentBlockParams`, and your visitor's `visitBlockParams` does too. Beta code makes the swap from `BetaContentBlockParams`.

**History reader.** The `role()` checks can stay. `content()` gives a `MessageContentParam`, but the beta reader receives an `Optional<BetaMessageContentParam>`, since a beta system message may have no content; please cover the empty case. The debug dump calls `_role()`, `_content()`, and `_additionalProperties()` on the union. Those methods moved, so call them on the result of `asUser()`, `asAssistant()`, or `asSystem()`.